**If a response contains a tool call, I execute it. Any reason to change that?**

*That rule has served our Claude agent well. We're adding the Resumable Messages beta now.*

Yes. When `stop_details.resumption` has no `available` token, let `stop_reason` decide before anything runs:

- **`refusal`:** Don't run the response's tool calls.
- **`schema_enforcement_failed`:** This case is rare. Discard the response, and don't run its tool calls either.
- **`tool_use`:** Add the response's `content` to the turn's `assistant` message, then handle your client tools.

The `tool_use` case carries one more change. A resumed turn spans several responses, and the earlier ones can have tool calls too, so don't look at the last response alone when you handle them.